**Can I fail my liveness probe when the Claude Code self-hosted runner's `last_poll_age_ms` gets too high? Seems like a better signal than a 200.**

Don't wire it into liveness. In the `/healthz` body of a runner in a Claude Code self-hosted environment (public beta on Team and Enterprise plans), `last_poll_age_ms` measures the time since the last successful poll. That number also climbs whenever the runner can't reach Anthropic, so it doesn't mean the process is dead.

Split the two jobs. Leave the liveness probe on the HTTP status code of `GET /healthz`, and send `last_poll_age_ms` to your alerting, where a rising value is worth a look.